**Exploring where each customer type gets stuck**

A team that wants to see what frustrates each kind of customer, stage by stage and in the customers' own words, can have Claude assemble that view. Claude draws on survey responses, interview transcripts, HubSpot deal notes and Intercom conversations to group customers by behavior. It then lays out every group as a persona with a clickable timeline, beginning at first contact and reaching daily use, where real quotes accompany the pain points. Claude delivers this explorer as an interactive artifact.